Doctors at a clinic want a tool that reads a patient's long file and surfaces whatever relates to today's complaint. The developer's first prompt simply says to list useful information, with nothing tying the list to the file.

Quote extraction fits here: Claude quotes the relevant passages first and works from them, which helps current models (Claude 4.6 and later, and Claude Haiku 4.5) ignore unrelated text. This sample prompt sets a role, supplies three indexed documents, and separates the two outputs by tag:

```xml
You are an AI physician's assistant. Your task is to help doctors diagnose possible patient illnesses.

<documents>
  <document index="1">
    <source>patient_symptoms.txt</source>
    <document_content>
      {{PATIENT_SYMPTOMS}}
    </document_content>
  </document>
  <document index="2">
    <source>patient_records.txt</source>
    <document_content>
      {{PATIENT_RECORDS}}
    </document_content>
  </document>
  <document index="3">
    <source>patient01_appt_history.txt</source>
    <document_content>
      {{PATIENT01_APPOINTMENT_HISTORY}}
    </document_content>
  </document>
</documents>

Find quotes from the patient records and appointment history that are relevant to diagnosing the patient's reported symptoms. Place these in <quotes> tags. Then, based on these quotes, list all information that would help the doctor diagnose the patient's symptoms. Place your diagnostic information in <info> tags.
```

The evidence goes in `<quotes>`, and the diagnostic information built on it goes in `<info>`.